A freelance Node.js developer needs a backend function that produces the credential his client's Zoom bot presents on every join. The Zoom plugin in Anthropic's knowledge-work-plugins repository shows how to build this Meeting SDK JWT (JSON Web Token) signature with the `jsrsasign` library:

```javascript
const KJUR = require('jsrsasign');

function generateSignature(sdkKey, sdkSecret, meetingNumber, role) {
  const iat = Math.round(Date.now() / 1000) - 30;
  const exp = iat + 60 * 60 * 2;

  const payload = {
    sdkKey: sdkKey,
    mn: meetingNumber,
    role: role,
    iat: iat,
    exp: exp,
    tokenExp: exp
  };

  const header = { alg: 'HS256', typ: 'JWT' };

  return KJUR.jws.JWS.sign('HS256',
    JSON.stringify(header),
    JSON.stringify(payload),
    sdkSecret
  );
}
```

Here `sdkKey` is the SDK Client ID and `mn` is the meeting number. The `role` field is 0 for participant or 1 for host. `iat` sits 30 seconds in the past, `exp` comes 2 hours after `iat`, and `tokenExp` equals `exp`. Header and payload are both JSON-stringified, and the SDK Client Secret is passed as `sdkSecret`. The function runs server-side.